**Q: One of our MCP servers has a long name with a dot in it. No idea whether Claude Sonnet 5.6 will take it. How do I find out, and what's the fix in Go?**

Try it directly: send Claude Sonnet 5.6 a request through the MCP connector that lists that server. An unacceptable name produces a 400 error that gives the limits.

If it's rejected, the new name has to go in two places. In Go those are `MCPServers` and `Tools`, which correspond to `mcp_servers` and `tools` in the request body. Java and PHP call the first field `mcpServers`, while C# uses `McpServers` and `Tools`.

A conversation already in progress needs more: update `ServerName` in each `mcp_tool_use` block you send back, and use `"drop_block"` for `prefix_mismatch_behavior` until it ends.